Kenji's dashboard of Claude Code activity is missing colleagues who certainly worked that day. His script makes one call, stores what arrives and stops. His first idea for a fix is to send page numbers such as 2 and 3.

The Claude Code Usage Report, the beta Claude API endpoint `GET /v1/organizations/usage_report/claude_code`, paginates with cursors rather than numbers. Its response object, `BetaClaudeCodeUsageReport`, holds three fields: `data`, the array of usage records; `has_more`, true when more records lie beyond the current page; and `next_page`, an opaque cursor token that is null when no pages remain. Kenji copies the `next_page` value into the optional `page` query parameter:

```bash
curl -G https://api.anthropic.com/v1/organizations/usage_report/claude_code \
    -H 'anthropic-version: 2026-10-21' \
    -H "Authorization: Bearer $ANTHROPIC_API_KEY" \
    -d 'starting_at=2026-07-01' \
    -d 'page=page_MjAyNS0wNS0xNFQwMDowMDowMFo='
```

His script repeats this with each new token until `next_page` is null.